File work is a frequent use of the bash tool in the Claude API, which lets Claude request shell commands that the developer's application runs. Three typical requests look like this:

```bash
# Process data
wc -l *.csv && ls -lh *.csv

# Search files
find . -name "*.py" | xargs grep "pattern"

# Create a backup
tar -czf backup.tar.gz ./data
```

Because the application keeps one bash process alive across tool calls, a file such as `backup.tar.gz` is still present for the next command.